Hannah inherited a logistics company's data project after its author left. One table feeds a delivery dashboard that has been loading slowly, and before touching it she wants to know what it depends on, what depends on it and how it has been doing.

The dbt plugin for Claude lets users browse dbt models directly from Claude, and its Claude marketplace listing includes eight model-related tools:

```
get_all_models
get_mart_models
get_model_details
get_model_parents
get_model_children
get_related_models
get_model_health
get_model_performance
```

By name, `get_model_parents` and `get_model_children` line up with her dependency questions, while `get_model_health` and `get_model_performance` line up with the slowdown. For getting oriented in an unfamiliar project, the list also offers `get_all_models`, `get_mart_models`, `get_model_details` and `get_related_models`. The plugin's page is claude.com/marketplace/plugins/dbt.